If you finished `/install-github-app` in Claude Code but the Claude Code GitHub Action workflows are not active, check whether the setup pull request was created and merged, since that step turns them on. Tagging `@claude` in an issue comment afterward tests the mentions workflow. The pull request comes from a branch that Claude Code pushed, with workflow files that already use your secret, and GitHub opens ready for you to create it after you approve the listed changes with **Yes, make these changes**.